**At what point in the OAuth flow does the customer get the email saying that linking is done?**

At the code exchange. In Linked billing, the Claude Platform OAuth beta feature that lets a customer's Claude organization pay for your app's usage, the linking email is sent when your back end exchanges the code after the customer approves. If the customer approves and your back end never exchanges the code, there is no email. There is also none when a customer approves again while still linked. Don't rely on this email to tell customers that they're linked, since Anthropic doesn't guarantee that it is sent or delivered; confirm the link in your own product.